**The static pin check in scan-plugins**

The static pin check is a part of the scan-plugins GitHub Action (anthropics/claude-plugins-community) that works independently of the action's AI review. It is deterministic and auth-free, and it runs even when no Anthropic credentials are configured. For each scanned marketplace entry, it statically classifies every MCP server declared in `.mcp.json` and under `mcpServers` in `plugin.json`. The classifier logic lives in `lib/pin-check.sh`, and its golden vectors are kept in `test-pin-check.sh`.